One division of a shipping-container leasing firm uses Claude Platform on AWS, and another uses Claude Models on Google Cloud (Anthropic managed). The network team wrote a single outgoing rule for Anthropic's inbound IP addresses, the ones used to reach the Claude API directly, and neither division's requests get through.

On both platforms, API requests go to the cloud provider's endpoint instead:

- **Claude Platform on AWS:** `aws-external-anthropic.{region}.api.aws`, with `{region}` replaced by the workspace's AWS region. It resolves to AWS IP address ranges, which AWS publishes.
- **Claude Models on Google Cloud (Anthropic managed):** `claude.googleapis.com`, Google Cloud's gateway, which forwards requests to Anthropic.

Each division needs outgoing access to its own provider's endpoint. Anthropic's inbound ranges don't apply to these API requests.